Linked billing takes two steps for a builder to start. First, the builder creates an OAuth app in the Claude Console. Second, the builder adds `billing_policy` to the requests that the customer pays for. The feature, which Anthropic announced in beta on November 17, 2026, lets a product built on the Claude API bill a customer's usage to that customer's Claude Platform organization.